A security-minded engineering manager is reviewing his team's use of Claude Code. He asks what would stop malicious code from quietly adding an automatic command to a developer's configuration, and what such a command could do.

The feature in question is hooks, which run on session events and execute arbitrary shell commands with the user's permissions. Claude Code includes a safeguard for his first concern: direct edits to hook configuration files require review in the `/hooks` menu before taking effect. This prevents malicious code from silently adding hooks to the configuration.

The safeguard has a limit. Once a developer configures and approves a hook, it executes at that developer's permission level. The review step governs whether an edited hook takes effect, and it does not reduce what an approved hook is able to do.